Kofi, an office manager learning Python in the evenings, ran a course notebook and asked Claude to remind him about a supplier call. The notebook printed a confirmation. The day came, nothing alerted him, and he went looking for a bug.

Nothing is broken. In the reminder example from the Claude Academy course on Claude with Google Cloud's Vertex AI, the `set_reminder` tool function is only a placeholder. It prints the timestamp and content as confirmation and does not actually set a system reminder. The course's own test prints "Setting the following reminder for 2050-06-27T00:00:00: Doctor's appointment".

With Claude tool use, Claude requests a call and the developer's function does the work, so the result is whatever that function implements. To receive real alerts, Kofi has to replace the placeholder's printing with code that sets a reminder.